# Design note: the "Claude Code" workspace in the Claude Console

Organizations that reach Claude Code through the Claude Console, also called API organizations, are billed per token. They control that spend in two ways: the organization's spend limit and workspaces. The Console lets administrators set a spend limit on a workspace and view cost and usage reporting.

**Where the workspace comes from.** Nobody has to create it. When a member signs in for the first time and Claude Code creates an API key for them, a workspace named "Claude Code" appears in the Console organization automatically.

**What it is for.** The workspace is reserved for Claude Code authentication and usage. You can't create API keys for it yourself, so don't plan to issue one from it for a script or another application.

**How it relates to rate limits.** In most organizations, Claude Code requests in this workspace count against the organization's overall API rate limits. Developer sessions and the organization's other API traffic therefore draw on the same allowance. To bound the portion this workspace can take, give it its own rate limit on the Console's Rate limits page. This is a separate control from a workspace spend limit, which caps money.

**A reporting detail to expect.** Developers can also sign in without an API key. Their Claude Code usage is included in the **No API key** entry on the Console's Cost and Usage pages, so read that entry when you add up what Claude Code consumed.